**Q: My parser for Claude compliance activities keys removed role mappings on `organization_id`. That's still the recommended identifier, right?**

Not for those entries. When the Claude Compliance API (`GET /v1/compliance/activities`) returns an `org_idp_connection_deleted` activity, which records the removal of an identity provider connection, its `role_mappings_removed` array lists the group-to-role mappings removed with it. Inside each entry, the `organization_id` field (a value like "org_01Ab...") is deprecated. Use the entry's `organization_uuid` instead, which is the UUID of the organization that the mapping belonged to.

One case needs care when you switch: `organization_uuid` is optional and is not set on events recorded before the field existed. Your parser should read `organization_uuid` first and still cope with older entries in which it has no value.